**`variant_fields_present`: billing consequences**

`variant_fields_present` is one of the reasons that Claude's beta Messages API gives under `usage.fallback_credit.status` when a `fallback_credit_token` was presented but the status is `not_applied`, meaning that no reprice took place. If the API served that retry on a best-effort basis, the retry has already been billed at normal price, and nothing redeems retroactively. The token is not necessarily lost, however. A corrected re-send, with the fields listed in `remove_to_redeem` taken out, can still redeem it as long as it falls inside the token's five-minute window.